**Loading Skills through `container` without a beta header**

A Messages API request on the Claude API can load Skills through its `container` parameter with no Skills beta header, and calls to `/v1/skills` can omit it as well. Older integrations were not forced to change, because a request that includes the header behaves as it did before. This has held since August 19, 2026, the date Agent Skills and the Skills API came out of beta. The header that became unnecessary is `skills-2025-10-02`.